# Lookup table: which action reaches leftover content

A successful delete in the Compliance API for Claude Enterprise is permanent, yet it does not always remove related content. This table starts from the item that remained and names the action that reaches it. The API deletes require a Compliance Access Key with `delete:compliance_user_data`.

| Leftover item | Survives | Action that reaches it |
| --- | --- | --- |
| Code artifact Claude created in a chat | Deleting the chat | Delete code artifact |
| Code artifact a user created by sharing chat content | Deleting the chat | Delete code artifact |
| Copy of a file in a chat's session in the cloud | Delete file | Delete the chat, which deletes the sessions started for it |
| Copy kept for running code, for a file uploaded to a chat with code execution on | Delete file | Delete each chat that uses the file |
| Cowork scheduled task in a classic project | Delete project | The owner deletes it in claude.ai |
| File that Claude gave a user | Sometimes, deleting the chat | Delete file, by ID |

**Cloud sessions.** A chat delete goes one level deep. Sessions started by the chat's own sessions are not deleted.

**Scheduled tasks.** This row has no API route, because no Compliance API endpoint deletes these tasks.

**Files from Claude.** In the unified Claude experience, nearly all such files disappear with the chat. The exceptions are files that another chat or project in the organization uses, and files Claude gave before October 8, 2026, which can persist regardless of how the chat was deleted. Their IDs must be collected from Get chat messages while the chat exists, since no endpoint lists remaining files by chat afterward.